**Webhook logging and `test-token.js`**

Webhook logging and `test-token.js` are two debugging tools in the Team Chat troubleshooting guide of the partner-built Zoom plugin (anthropics/knowledge-work-plugins). The first prints each incoming webhook's event, payload and headers:

```javascript
app.post('/webhook', (req, res) => {
  console.log('=== Webhook Received ===');
  console.log('Event:', req.body.event);
  console.log('Payload:', JSON.stringify(req.body.payload, null, 2));
  console.log('Headers:', req.headers);
  // ... handle webhook
});
```

The second is a script that tests token generation. It imports `getChatbotToken` from `./utils/auth`, calls it, and shows only the first 20 characters of the token:

```javascript
const token = await getChatbotToken();
console.log('Token:', token.substring(0, 20) + '...');
```